**I want to cap a Claude Managed Agents session at twenty-five dollars. So `"amount": 25`, right?**

That value is wrong on two counts: `amount` is a string, and its unit is cents. Twenty-five dollars is `"2500"`, while `"25"` would mean 25 cents. In the Managed Agents beta, the cap goes in the `budget` field of the CreateSession body:

```json
{
  "agent": "agent_abc123",
  "environment_id": "env_abc123",
  "budget": {
    "type": "limit",
    "max_list_cost": { "amount": "2500", "currency": "USD" }
  }
}
```

This sets a hard limit of $25.00 on the session's list-priced spend, and `USD` is the only currency. Set the budget when you create the session, because an update can change or remove a budget but cannot add one.